How many pieces should the job be cut into? A wine importer's developer is asking this about 130,000 tasting notes that Claude will condense to one line each. Some notes come with label photos, so those requests are much heavier than the text-only ones.

Claude's Message Batches API, which processes Messages API requests asynchronously at half the standard price, caps each batch in two ways: up to 100,000 requests, or up to 256 MB. A batch has to stay within both figures.

At 130,000 requests, the importer needs at least two batches on count alone. The photo requests may reach 256 MB well before they reach 100,000, so the script should track the running size as well as the count. When either number nears its cap, the TypeScript code calls `client.messages.batches.create` with the group it has gathered and starts a new one.